`/.well-known/oauth-authorization-server/realms/example` is the file to edit for split metadata when the new `issuer` has the path `/realms/example`. Split metadata is the Claude Enterprise method that lists tunnel hostnames in OAuth documents so that sign-in works through an MCP tunnel. For an `issuer` without a path, edit `/.well-known/oauth-authorization-server`. An authorization server that publishes only `/.well-known/openid-configuration` has that document edited instead.